**Q: I added a connection for @Claude in the admin settings a few minutes ago and went back to the Slack thread I'd been using. It should pick up the new connection on my next message, shouldn't it?**

It won't in that thread. According to the `config-guide` skill of the claude-tag-troubleshoot plugin, a newly installed connection, meaning an authenticated link to an external service, takes effect on the next new session. Existing Slack threads keep the configuration they were started with. Your thread began before you added the connection under Claude in Slack in the claude.ai admin settings, so it still runs with the earlier setup. Start a fresh thread and tag `@Claude` there to use the new connection.